Capturing complete, untruncated Messages API traffic from Claude Code means writing it to a directory: the `api_request_body` and `api_response_body` log events then hold a `body_ref` path rather than the JSON. Inline capture, chosen with `1`, cuts bodies at the content limit. Either way, a body may contain the whole conversation history, and nothing is captured by default. Both modes are values of `OTEL_LOG_RAW_API_BODIES`, which Claude Code accepts from the shell, user settings, or managed settings but not from project or local settings.

```bash
export OTEL_LOG_RAW_API_BODIES="file:/home/you/api-bodies"
claude
```